Customers of a small online bakery tell Olu that the ordering page sometimes stalls. He hosts it on Nimbus Land and wants to learn whether errors are piling up, whether traffic spiked, or whether the page is slow in people's browsers.

The Nimbus Land plugin for Claude includes monitoring tools aimed at these questions. For errors there are `list_errors` and `get_error`. Traces are covered by `list_traces` and `get_trace`, and incidents by `list_incidents`. For visits and browser performance, the plugin offers `get_analytics`, `get_traffic` and `get_browser_vitals`. Olu can describe the complaints to Claude and ask it to look into them, since the plugin's Claude marketplace listing names reading logs and errors among the things Claude does to keep a deployed app running.